Anthropic's Opus 4.8 to Opus 5.5 migration test used a customer support benchmark to examine prompting anti-patterns. Starting from a clean prompt, Anthropic planted one anti-pattern at a time: a retired thinking setting, a pair of contradictory refund rules, a manual scratchpad, "verify twice", "be maximally thorough", and a mandatory six-step procedure. This gave six legacy prompts. Each was run on Opus 4.8, on Opus 5.5 with only the model ID changed, and on Opus 5.5 after running `/claude-api prompt-audit`, a Claude Code command, once per prompt.